**Which of `name`, `model`, `system`, and `description` can be set to nothing on an existing Claude Managed Agents agent?**

Only `system` and `description`. In an update, each of the four is replaced by whatever new value you send. Passing `null` (`None` in Python) for `system` or `description` clears it. `model` and `name` can be changed but never emptied, because every agent must have both. In the Python SDK:

```python
updated_agent = client.beta.agents.update(
    agent.id,
    version=agent.version,
    description=None,
)
```

Simply leaving `description` out of the request would not clear it, since omitted fields keep their stored values. Claude Managed Agents is in beta.